**Troubleshooting: no version 2 upgrade steps in the `anthropics/anthropic-cli` repository**

*Symptom.* A developer on an earlier release of the Anthropic CLI, Anthropic's command-line tool, wants to move to version 2. Under the "Migration guide" heading in the `anthropics/anthropic-cli` repository, they find one sentence and no list of steps.

*Cause.* That heading is only a pointer. The migration guide itself, which is the set of instructions for upgrading the CLI to version 2, is part of the Claude API docs.

*Resolution.* Go to the Claude API docs and work through the CLI's migration guide there.

*Answering the same question from a teammate.* If a colleague asks, "How do we get our Anthropic CLI onto version 2?", a correct reply names both the document and its location: "Follow the migration guide in the Claude API docs." Sending the colleague to the `anthropics/anthropic-cli` repository adds a step, because the repository refers them on to that same guide.